A team that wants Claude Code usage data and project management figures in one report can ask Claude to produce it, combining Claude Code telemetry with metrics drawn from Linear. This approach to automated reporting comes from Kashyap Coimbatore Murali's guide to measuring the return on a Claude Code investment. The guide is published as `claude_code_roi_full.md` in the anthropics/claude-code-monitoring-guide repository on GitHub.